**All variables vanished in PowerShell but work in Bash**

After Owen added his direnv output to a Claude Code startup hook, every session variable disappeared from PowerShell commands, including simple ones that had worked earlier. Bash commands were unaffected.

His hook writes to `CLAUDE_ENV_FILE`, the file where hooks persist variables for later commands. In Claude Code v2.1.296 or later, PowerShell commands get those variables only when each line is blank, a `#` comment, or a plain assignment. One line of another kind means PowerShell receives none, while Bash still receives all.

Lines that trigger this include:

- `export PATH="$PATH:./node_modules/.bin"`, because `$PATH` is unescaped
- a `source` command
- the `$'...'` strings printed by `direnv export bash`

To confirm, Owen runs `claude --debug` and looks for `Session environment is not all plain assignments`. He then replaces the direnv lines with plain ones such as `export NODE_ENV=production`, and checks what other hooks wrote, since their lines count too.